**Q: I just pasted my weather server into `claude_desktop_config.json` while Claude for Desktop was open. Am I done, or is there another step?**

Two steps remain: save the file, then restart Claude for Desktop. They complete the setup after you add a Model Context Protocol (MCP) server under the `mcpServers` key of that configuration file. If no MCP UI elements appear after the restart, recheck the entry, because they show up only when at least one server is properly configured. The path to the server must be absolute, and for a Python server launched with `uv`, the `command` field may need the full path to the `uv` executable.